A person who wants to ask Claude about their meetings, or to build a deliverable based on what people actually said on a call, needs Claude to reach the record of those meetings. One plugin in the Claude marketplace serves this purpose by providing access to the user's meeting summaries, meeting transcripts and action items. Its name is Fathom.